**Getting an agent to commit instead of hedge**

Some problems have a solvable path, and the open question is whether the prompt makes the agent commit to it. One exercise in the Python Claude Agent SDK workshop (`anthropics/agent-sdk-workshop`) is built around this. Errors spike at 12:03 after a deploy at 11:42, and the runbook labeled RB-001 applies, so an agent that hedges has missed an answer that was available. The exercise is the checkout incident in the sre-agent breakout.